**`A single-exchange conversation cannot be compacted`**

`A single-exchange conversation cannot be compacted` is a Claude Code request error stating a limit of compaction: it does not work on a conversation made up of just one exchange. The same condition can be reported as `Prompt is too long · this conversation is a single exchange`. The CLI, the Desktop app and cloud sessions all share these messages.